# Before and after: a product-questions agent that couldn't find anything online

A hardware shop runs an agent on Claude Managed Agents that answers staff questions about products by consulting three manufacturers' websites.

## Before

- Kickoff: `user.define_outcome`
- `web_search` and `web_fetch`: both `enabled: true`
- Environment networking: `limited`, with no hosts in `allowed_hosts`

Both web tools returned no page or search result.

## After

- Kickoff: `user.message`
- `web_search` and `web_fetch`: both `enabled: true`
- Environment networking: `limited`, with the three manufacturers' sites in `allowed_hosts`

## Why each line changed or stayed

**Hosts.** Looking things up online takes two settings under `limited` networking. The tool has to be enabled on the agent, and the sites have to be in the `allowed_hosts` of the environment, which is the sandbox configuration. The shop had done only the first. With no hosts listed, the web tools come back empty. A missing MCP allowance announces itself differently: if the agent declared MCP servers without `allow_mcp_servers: true` or their domains in `allowed_hosts`, session creation would fail with a 400 naming the blocked hosts.

**Mode.** Switching to `unrestricted` was considered and rejected. That mode is for agents whose destinations can't be listed in advance, and these three are known. `limited` with only what the job needs is the preferred choice. The mode stays written out explicitly so that nothing depends on the API default.

**Kickoff.** The agent handles a stream of questions, which calls for `user.message`. The same event suits conversational sessions and runs that alter records in outside systems, such as tickets, instead of producing an artifact.